The demand-draft skill in the claude-for-legal litigation-legal plugin has a rule that verbatim quotes must be verbatim. Claude is told never to put quotation marks around words attributed to the counterparty, their counsel, a witness or any document without the exact passage in hand. Instead it paraphrases with a placeholder: "Your [date] email stated X `[verify exact quote — email cite pending]`." Each `[verify exact quote]` must be flagged in the reviewer note before the letter leaves. The skill reasons that the counterparty will test every quoted line, and that misquoting a contract provision is the fastest way to lose credibility with opposing counsel.